You may already have a tunnel on Claude Platform, or you may want one created for you. The MCP tunnels setup component (research preview) handles either case in `setup init`. Giving no tunnel ID leads to a new tunnel, unless an earlier run saved an ID in the output destination. Attaching to an existing tunnel takes its `tnl_...` ID, passed through the `TUNNEL_ID` environment variable or through `--tunnel-id`, a flag without a default value.

```bash
setup init --api-url <claude-api-base-url> --output dir:/path --tunnel-id tnl_...
```